**One call for the invoice header and another for the rows?**

*My plan is two Claude requests per invoice: one for the number, date, customer and total, then a second for the itemized rows. Is the split necessary?*

It isn't. One structured outputs request, in which Claude's response follows a schema you send, can extract flat fields and repeated records together. In the Anthropic Python SDK, describe a row as its own Pydantic class and declare a list of it:

```python
from pydantic import BaseModel


class LineItem(BaseModel):
    description: str
    quantity: float
    unit_price: float


class Invoice(BaseModel):
    invoice_number: str
    date: str
    total_amount: float
    line_items: list[LineItem]
    customer_name: str
```

Pass `output_format=Invoice` to `client.messages.parse()`. The header values and the `line_items` list both arrive in `response.parsed_output`.